**Who can edit the skip list, and where edits show up**

A team lead at a crane-rental company asks a developer to take one role off prompt checking, then asks how anyone would know it had happened. The company runs Inference hooks on Claude Enterprise, where an AI security server allows or denies prompts and custom roles can be excluded under **Who is inspected**.

Configuring Inference hooks takes the `organization:manage` permission, held only by **Owner** and **Primary owner**, and changing exclusions requires identity management permission.

Each edit to the exclusion list lands in the organization's Activity Feed as a role permission change. Look for `rbac_role_permission_added` and `rbac_role_permission_removed`. The feed also records changes to **Inspect**, the setting that chooses between **Everyone except excluded roles** and **Only selected roles**, and changes to which roles are inspected.